**Q: I exported `CLAUDE_CODE_ENABLE_TODO_TOOLS=1` in my shell, and my own session tracks tasks fine. Why don't my split-pane teammates?**

Claude Code doesn't pass that shell variable to a split-pane agent team teammate, which is a separate Claude Code process. If you have no `--tools` list or deny rule, and the variable is unset for the teammate, it has whichever task-tracking tools (`TaskCreate`, `TaskList` and the rest) its own model has by default. Opus 4.7, Sonnet 4.6, Haiku 4.5 and earlier models get them by default, while later models generally need an opt-in.

To set the variable for the teammate too, pass it through `--settings` when you start your session:

```bash
claude --settings '{"env":{"CLAUDE_CODE_ENABLE_TODO_TOOLS":"1"}}'
```